**Native Claude Code uninstall in Windows PowerShell**

On Windows, a native installation of Claude Code is uninstalled from PowerShell by removing the binary and the version files:

```powershell
Remove-Item -Path "$env:USERPROFILE\.local\bin\claude.exe" -Force
Remove-Item -Path "$env:USERPROFILE\.local\share\claude" -Recurse -Force
```

Taking out the `PATH` entry that the installer added is a separate step done in the Windows interface. Open **System Properties > Environment Variables**, edit the `Path` variable for your user, and delete any entry whose ending is `.local\share\claude\bin`.